**Finding decided precedents that resemble a pending case**

A fraud reviewer looking at a pending transaction wants earlier cases that are similar in meaning and already have a decision. The Claude Cookbook's MongoDB Atlas example for Claude Managed Agents gets this semantic recall by comparing embeddings: it returns the documents nearest to a query vector and restricts them, through the `status` field, to decided cases. MongoDB's `$vectorSearch` stage does the matching, and the Python builder that produces it is `build_vector_pipeline`. Here `query_doc` is the pending case and `coll` the transactions collection:

```python
hits = list(coll.aggregate(build_vector_pipeline(query_doc["embedding"], limit=3)))
```